So that a safety enforcement action can apply to one end customer rather than a whole organization, Claude requests can be attributed to that customer. A team on Microsoft Foundry that wants this should start by checking where its deployment is hosted, since only Anthropic-hosted deployments qualify. Next, it links the organization holding its Foundry resource to the Claude API organization that created the profiles. With that link made, its requests can carry the customer's user profile ID.